**Q: After I update a plugin marketplace's default through the Claude Plugins API, what comes back? I need to parse it.**

The Update Plugin Marketplace endpoint (`POST /v1/organizations/plugin_marketplaces/{marketplace_id}`, Claude Enterprise organizations only, not those with HIPAA readiness enabled) returns a `PluginMarketplace` object. An example 200 response:

```json
{
  "id": "marketplace_01HxQ3v9KpZ2mTn8RwLc4Ys7",
  "created_at": "2026-03-14T09:26:53.589793Z",
  "default_installation_preference": "auto_install",
  "last_sync_ended_at": "2026-03-14T09:26:53.589793Z",
  "last_sync_read_sha": "9fceb02d0ae598e95dc970b74767f19372d61af8",
  "name": "engineering-tools",
  "owner": {
    "type": "organization"
  },
  "source": "directory",
  "sync_status": "success",
  "type": "plugin_marketplace"
}
```

In this example, `type` is `"plugin_marketplace"`, `owner` is a nested object whose `type` is `"organization"`, `source` is `"directory"` and `sync_status` is `"success"`. The object also carries the `id`, the `name`, two timestamps, `last_sync_read_sha` and `default_installation_preference`.